Two Claude models are being compared for a crossword-clue generator, and their scores come out strangely alike. The developer has confirmed that each request names the right model, so he assumes the tie is real.

The request only shows what was asked for. A provider fallback or a capacity reroute can substitute another model, and a score served by the wrong model measures nothing. The evidence is the `model` field in the API response.

The check has two steps. First, he runs a smoke case, one quick trial through the eval, and reads `model` from the response. Then he asserts it on every call, so a substitution partway through a run is caught too. Apart from documented alias-to-snapshot resolution, where a short name resolves to a specific model version, a mismatch fails the attempt loudly.